A paralegal has been asked to list everything in a 90-page supply agreement that bears on early termination. He presses Ctrl+F, types "terminate", and worries about clauses that say "cancel", "expire" or "wind down" instead. He also needs to show the attorney where each point comes from.

Claude for Word, the Word add-in for Pro, Max, Team, and Enterprise plans, handles both parts. Its semantic navigation looks for meaning rather than relying only on keyword search, so it finds every provision touching a theme. With the agreement open, he asks the add-in which provisions deal with ending the contract early. When he asks questions about the document, the answers carry clickable section citations, and he can click each one to check the clause it refers to.